A Model Context Protocol (MCP) server that needs something from the client while handling a tool call can bundle one or more requests, elicitation or sampling for example, into a map with string keys. The client's answers travel back in a second string-keyed map. Proposal SEP-2322 (Multi Round-Trip Requests, created 2026-02-03) names the outgoing map `InputRequests` and the returning one `InputResponses`. Since SEP-2322 preserves the design as accepted, later protocol changes appear only in the current specification and its changelog.